**I want to run the knowledge-wiki quickstart on my own PDFs and spreadsheets, some of them sent by the other side of a deal. How do I set that up?**

Set `COOKBOOK_DOCS` to a folder of provenance-stamped `.txt` files, and the knowledge-wiki quickstart in anthropics/claude-quickstarts builds from those. To get your files into text, `kw.normalize_any` converts PDFs, Word, Excel, PowerPoint and email. The README warns that Office files from a counterparty are untrusted input. Convert them in a container, or on a machine you don't mind exposing to a malformed file, or turn them into text beforehand with a tool you trust.